**Q: I use Bitly for short links at work. Is there a way to handle them from inside Claude instead of jumping between tabs?**

Yes. A Bitly plugin is listed in the Claude marketplace at claude.com/marketplace/plugins/bitly. According to that listing, the plugin lets you create, track and manage Bitly links and QR Codes directly from Claude without switching contexts. That description covers three kinds of work, namely making links, following their performance and maintaining them afterward, and it applies to QR Codes as well as to links. The plugin does this through named tools, such as `create_short_link` for a link and `create_qr_code` for a QR Code.